**Q: I inherited a TypeScript project from mid-2025 and I'm trying to work out what its Anthropic SDK could do. Which versions brought in Claude 4 and Opus 4.1?**

Version 0.52.0 of the Anthropic TypeScript SDK, released on 2025-05-22, added the Claude 4 models. The same release added the Files API, the code execution tool and the MCP (Model Context Protocol) connector.

Opus 4.1 came later: version 0.58.0, dated 2025-08-05, added the model ID `claude-opus-4-1-20250805`. Watch that release when upgrading an old project, because 0.58.0 also removed older deprecated models. If the inherited code names older models, review those references as you move past 0.58.0. A project on 0.52.0 through 0.57.0 has the Claude 4 additions but predates `claude-opus-4-1-20250805`.